# Questions and answers: Windows devices, launchers and preinstalled SSH programs

These answers are for administrators whose Windows devices run Claude Desktop and connect to Linux SSH hosts where the remote server and Claude Code are preinstalled.

**What value turns on `sshHostProgramsPreinstalled` on Windows?**
A `REG_DWORD` of `1`, which is the Windows form of `true`, written to the machine-level policy.

**Our existing keys are in `HKCU`. Can they stay there?**
No. Move them from user policy (`HKCU`) to machine policy (`HKLM`) before adding the new key. As soon as machine policy holds a value, Claude Desktop ignores user policy entirely.

**Can the policy contain only this key?**
The key is meant to sit with your other Claude Desktop keys. A profile or policy containing nothing else leaves the local configuration in force, yet it changes other behaviors on the device.

**Some hosts have a corporate launcher in `processWrapper`. Are they exempt from preinstalling?**
They need the remote server and Claude Code like other hosts. In addition, set `claudeCodeProcessWrapperEnabled` to `true` in the profile or policy that carries `sshHostProgramsPreinstalled`. If you use a bootstrap response or the Enterprise Admin Console, set it there as well. Skipping this can let new sessions start without the launcher.

**What will users notice?**
On the first connection from a device with the key on to a prepared host, Claude Desktop stops the remote server it started earlier from the home directory. Work under that server ends with it, so a turn that is underway gets cut off. Users can pick the conversation up again afterward. Warn them in advance and deliver the key while the hosts are idle.